To show ferry times, a coastal trip planner needs data from an operator's site where the timetable appears only after choosing a route, filling in a date and pressing a button. The developer already has Claude reading plain information pages and hopes the same setup will reach the timetable.

Those plain pages are read by Claude Platform's web fetch tool, which retrieves webpages and PDFs on the server side. It currently does not support websites dynamically rendered with JavaScript, so this timetable falls outside its reach.

For pages that need a real browser, whether for JavaScript rendering, clicking or filling forms, the alternative is the browser use tool. It is a client tool, which shifts work to the developer: the application drives the browser and returns page text or screenshots to Claude as tool results. The planner can keep web fetch for static pages and use the browser use tool for the timetable form.